When one managed MCP server needs different settings on Windows, macOS and Linux, Claude Desktop on 3P lets its `managedMcpServers` entry carry per-system values under `win32`, `darwin` and `linux` inside `platformOverrides`. Anything omitted falls back to the entry. A list or map given there replaces the entry's completely, so macOS devices below receive only `--fast`. Check every block carefully, because an error in one drops the server everywhere.

```json
{
  "name": "tickets",
  "transport": "stdio",
  "command": "/usr/local/bin/tickets-mcp",
  "args": ["--verbose"],
  "platformOverrides": {
    "darwin": { "args": ["--fast"] }
  }
}
```